**Is uploading my only way past a blocked version during release pipeline setup?**

*Claude Plugins API. I've always just uploaded again.*

Uploading comes last. Take the first case that fits:

1. Another stored version already has the content you want served. Repeat the step **Check the scan of the version you want served** for it.
2. The plugin is not pinned and the content scan does not withhold its served version. Finish the setup with that version, then send the new one through the steps for each new build.
3. Otherwise, upload a new version and repeat the step for it. Members can lose an unpinned plugin after an upload.

If that upload gets the same result and you have nothing more to change in the files, contact support rather than uploading again.